The Dragonboat plugin's listing in the Claude marketplace gives three example uses. The search example, "Show me all initiatives that are at risk," returns at-risk items with owners and health status. The create-intake example, "Create intake from this meeting note and assign to me," parses notes into structured intake items. The agentic workflow example, "Find Q2 2026 portfolio items for the Platform team and create a slide deck," filters data and hands off to generate a presentation.